A result of exactly 1.0 means every tool-calling response in a Claude API run held just one call. Take a run of ten responses, eight of which contain a `tool_use` block (a tool call). With eight calls in total, 8 divided by 8 gives 1.0 and shows no parallelism. With twenty calls, 20 divided by 8 gives 2.5, over the 1.0 mark that working parallel tool use should exceed. The two responses without tools never enter the division. This figure is the average tools per message.